`items` is the read-only list of Workspaces that the `anthropic_beta_workspaces` data source returns in the Anthropic Terraform provider. Each entry has eleven read-only attributes: `id`, `name`, `created_at`, `archived_at`, `display_color`, `tags`, `compartment_id`, `external_key_id`, `user_profile_id`, `data_residency` and `inference_data_privacy`. Both `created_at` and `archived_at` are RFC 3339 datetime strings, and `archived_at` is `null` if the Workspace is not archived. `display_color` is the hex color code that represents the Workspace in the Anthropic Console.